HR, FP&A, and Accounting can all count a head the same way when they reconcile with one common set of rules: a single cost-center map, one list of break categories for classifying differences, and agreed loaded-cost assumptions. In Claude Cowork, those rules travel inside a skill that you build and then share with teammates, the custom `/headcount-recon` skill.